**My Claude Code mod draws a little settings form and I keep getting `<Select> needs a key`. I did give it a key: `key: 3`. What's wrong?**

The value has to be a string, and `3` is a number. Claude Code reports `<Input> needs a key` or `<Select> needs a key` when an element in the tree your mod's `ui.render` hook returns lacks a `key` prop, has an empty one, or has one that isn't a string. Give the element a non-empty string:

```js
key: "size"
```

You fix `<Button> needs a key` the same way, by setting the button's `key` to a non-empty string.